Four things run server-side in the Chat SDK × Claude Managed Agents quickstart, the browser research analyst in the anthropics/claude-quickstarts repository: the tool loop, sandboxed web research, the state of the session and, optionally, memory stores. None of them is the job of Vercel's Chat SDK, which owns the chat window. All four belong to the agent behind the chat, and that agent is Claude Managed Agents.